Kenji works on a fixed income desk and follows companies that have issued bonds across several industries. Headlines, regulatory filings, and broker notes pile up faster than he can read them, and some of them ought to reach his credit and risk colleagues.

Market researcher addresses this workload. It is one of Anthropic's pre-built finance agent reference architectures, in the research and client coverage group. It tracks sector and issuer developments, synthesizes news, filings, and broker research, and flags items for credit and risk review. The tracking follows his industries and issuers, the synthesis combines his three reading piles, and the flags mark what his colleagues should examine.

Like the other nine templates, Market researcher packages the skills, tools, and data connections its workflow needs. Kenji's firm can customize it to its own data sources and review steps, and he reviews and approves the outputs before they move downstream.